**Q: Tool results in the Claude API are text only, right? My tool produces a chart image, and I assumed I'd have to describe it in words.**

No, you can return the image itself. On the beta Messages endpoint (POST `/v1/messages`), the `content` of a `tool_result` block may be a plain string, but it may also be an array of blocks. Six kinds are accepted in that array: text, image, search result, document, `tool_reference` and `browser_state`.

```json
{
  "type": "tool_result",
  "tool_use_id": "call_003",
  "content": [
    {"type": "text", "text": "Sales by month"},
    {"type": "image", "source": {"type": "url", "url": "https://example.com/chart.png"}}
  ]
}
```

One of the six is restricted. A `browser_state` block is allowed at most once per result, and only on a non-error result that answers a browser toolset member call.